**Q: New paralegal here. I keep mixing up "generic" and "descriptive." How does the claude-for-legal trademark clearance skill tell them apart?**

The `/clearance` skill in Anthropic's ip-legal plugin defines both in its knockout table, the list of intrinsic problems checked before any database search. According to that table, a mark is generic when the term is the category itself. Its example is "Soap" for soap, and the flag goes up when the mark names what the thing is.

A descriptive mark, in the table's definition, directly describes a feature, function, quality or ingredient. The flag applies when a consumer reads the mark and knows what the product does without imagination. In short, generic names the product category, while descriptive states something about the product.